**The `total_tokens > COMPACTION_THRESHOLD` branch in a manual chat loop**

This branch performs the compaction in the Claude Cookbook's Python chat example (November 2025). `total_tokens` is the last turn's input, cache and output tokens, and `COMPACTION_THRESHOLD` is the configured limit. The code sends the history plus `SUMMARY_PROMPT` (a string asking Claude for a continuation summary) with `max_tokens=4096`, joins the text blocks, and resets `messages` to one user message. `client` is an Anthropic SDK client and `MODEL` the model name.

```python
if total_tokens > COMPACTION_THRESHOLD:
    summary_response = client.messages.create(
        model=MODEL,
        max_tokens=4096,
        messages=messages + [{"role": "user", "content": SUMMARY_PROMPT}],
    )
    summary_text = "".join(
        block.text for block in summary_response.content if block.type == "text"
    )
    messages = [{"role": "user", "content": summary_text}]
```